# Reference note: the starting value of Publishing on Claude Team and Enterprise plans

**Publishing** is the Claude organization setting that governs whether users can submit their skills and plugins to the organization's library for everyone to use. It lives under **Organization settings > Plugins & skills**, on the "Policy" tab, and accepts "Requires review," "Open" or "Off." Its initial value depends on the plan and on two other settings, one of them the older **Share with organization** setting.

| Plan | Situation | Starting value |
|---|---|---|
| Team | **Share with organization** was already turned off | Off |
| Team | Any other case | Open |
| Enterprise | A Publishing setting was already chosen | The chosen setting is kept |
| Enterprise | No choice made, Skill and plugin security scanning on | Open |
| Enterprise | No choice made, **Share with organization** already on | Open |
| Enterprise | No choice made, neither of the above | Requires review |

Since many organizations begin on "Open," its behavior is worth knowing. User submissions are published with no owner approval, everyone in the organization can install them, and the submitter can't pick a different offering. On Enterprise plans with security scanning on, the item stays unlisted for others until the scan passes, usually within a few minutes. Enterprise users whose custom role doesn't permit publishing to the whole organization are still sent through review.

An Enterprise organization that wants to review every submission should select "Requires review."